`Model` and `AnthropicBeta` look like enums in the Anthropic Java SDK, but they are not closed Java `enum` types. Like the SDK's other enum-like classes, each has an `of(String)` factory method that takes any string. That makes it possible to name a model or a beta header that was released later than the SDK version in your build. The values below are placeholders.

```java
import com.anthropic.models.beta.AnthropicBeta;
import com.anthropic.models.messages.Model;

Model model = Model.of("some-new-model");
AnthropicBeta beta = AnthropicBeta.of("some-new-beta-2026-01-01");
```